Governance that nobody enforces quickly slides back to several plausible datasets competing for one concept, in the experience of Anthropic's data team. To keep that from happening to its analytics agents, the team found that canonical models and metric definitions need three kinds of backing: a mandate (downstream teams use the governed layer or justify not doing so), CI (bypassing changes fail review), and tooling (the agent is structurally routed to canonical definitions first). The article "How Anthropic enables self-service data analytics with Claude," dated June 3, 2026, lists this practice as enforcing your standards.